**Trying verdict rules before they can stop a request**

A team rolling out a new AI security server for Claude Enterprise may want it to see the checked items and issue verdicts while every deny is ignored for blocking purposes. Inference hooks support this with two settings together. **Enforce verdicts** must be on, because the server is never contacted while it is off. **Mode** must be set to the option meant for rollout rather than for handling outages, which is **Shadow mode**.